**Lab: a smoke test for US-only inference on the Claude API (Python SDK)**

This lab sends one Messages API request to Claude Opus 5.6 and checks the geography that the API reports back.

```python
client = anthropic.Anthropic()

response = client.messages.create(
    model="claude-opus-5-6",
    max_tokens=1024,
    inference_geo="us",
    messages=[{"role": "user", "content": "Name three uses for a hash table."}],
)

print(response.usage.input_tokens, response.usage.output_tokens)
assert response.usage.inference_geo == "us"
```

**What goes out.** The `inference_geo` argument is a field of the `POST /v1/messages` call, supported on Claude 4.6 and later models. Setting it to `"us"` confines model inference to US-based infrastructure. Its one alternative is `"global"`, the default, which permits any available geography so that performance and availability are optimal.

**What comes back.** The response's `usage` object holds `inference_geo` beside `input_tokens` and `output_tokens`. It states where inference actually ran, which is why the assertion reads it.

**Variation to think through.** Delete the `inference_geo="us"` line, and the request falls back to its workspace's `default_inference_geo`. Whether US inference is still guaranteed then depends on that workspace setting.

On Claude Models on Google Cloud (Anthropic managed), that fallback can never be `"us"`. Every workspace on that platform allows all inference geos and defaults to `"global"`, the Claude Console displays both settings as read-only, and workspace geo (where data is stored at rest) is not configurable either. An application there gets US-only inference in one way: each request carries `inference_geo: "us"`.